**How tool definitions shape Claude's tool calls**

In tool use on the Claude API, a developer defines each tool with a name, a description and a schema for its parameters. Several common failures trace back to those definitions.

Selecting the wrong tool is usually a description problem. If Claude calls tool A where tool B was intended, the descriptions are probably ambiguous. Sharper wording is the remedy, and it should separate the tools by when each one applies, in addition to what each one does.

A tool that is never called points to a different cause: a name collision or a schema that is too generic. Look through the whole tool list for duplicate names. Adding `input_examples`, sample inputs for the tool, makes the intended use concrete.

The remaining failures concern arguments:

- **Wrong types.** An ambiguous schema is the likely reason. Two fixes exist: `strict: true`, provided the schema falls within the JSON Schema subset that strict mode supports, or `input_examples`.
- **Invented parameters.** A parameter that appears nowhere in the schema suggests over-generation without strict mode. The fix is `strict: true`, again only for a schema in the supported subset.
- **Values outside an enum.** An enum is a fixed list of allowed values. Calls that stray from it likely come from missing strict mode or from a list that is too large. Cut the enum down, or supply `input_examples` that show valid choices.

Across these cases, `input_examples` serves three symptoms (the unused tool, wrong types and out-of-enum values), while better descriptions address the choice between tools.